The Add channel button is a control on Claude Tag's spend limits page in admin settings, and its addition is recorded in the Claude Code 2.1.286 changelog. With it, a spend limit can be set on any channel, including a private one. The channel is identified by its channel ID or by its Slack link.